The model menu at the bottom of the Claude for Outlook chat pane depends on a timely model list when the add-in connects through an LLM gateway with `gateway_api_format: anthropic`. The gateway's `GET /v1/models` endpoint must answer a user's token successfully within 5 seconds. After changing the gateway's models, the IT team checks this before asking users to reopen the Claude pane.